**Which helper to call in the Claude Cookbook memory notebook**

The Claude Cookbook notebook on memory and context management (Python, default model Claude Sonnet 4.6) keeps three helper functions in `demo_helpers.py`. They support two features. The memory tool (`memory_20250818`) lets Claude keep files under `/memories`, with your own code carrying out the operations. Context editing trims a growing conversation, for example by clearing old tool results.

**You want a finished answer: use `run_conversation_loop()`.** It calls Claude's API with the memory tool enabled, performs each memory operation Claude requests, repeats until Claude makes no more tool calls, and hands back the final response. The notebook's first code review session invokes it like this, where `memory` is the object that handles memory operations:

```python
response = run_conversation_loop(
    client=client,
    model=MODEL,
    messages=messages,
    memory_handler=memory,
    system="You are a code reviewer.",
    max_tokens=2048,
    max_turns=5,
    verbose=True,
)
```

**You want to act between API calls: use `run_conversation_turn()`.** It does the same kind of work but gives control back after a single API call. Pick it when you need fine-grained control over each turn instead of waiting for the whole exchange to end.

**You want to see what context editing did: use `print_context_management_info()`.** This helper reports clearing statistics, including how many tokens were saved and how many tool uses were cleared, so you can tell when context editing triggered.

The first two helpers are alternatives for driving the conversation: one runs to completion and one stops after a call. The third displays statistics and answers a different question from either of them.